**Release checklist for a C# job built on Claude Message Batches**

Run through these items before scheduling a job that sends a batch of message requests with the Anthropic C# SDK. In the code, `client` is an `AnthropicClient` and `batch` is the object returned when the batch was submitted.

1. **The three methods run in sequence.** All three live on `client.Messages.Batches`. `Create` submits the requests, `Retrieve` checks the status until processing has ended, and `ResultsStreaming` reads the per-request results.

2. **The job waits for `"ended"`.** The completion signal is `batch.ProcessingStatus` equal to the string `"ended"`, compared directly. The call to `ResultsStreaming` sits after the loop that waits for this value.

3. **The loop refreshes the batch.** Each pass assigns the value returned by `Retrieve` back to `batch`, so the condition tests a current status.

4. **The loop pauses between checks.** Anthropic's C# example waits 60 seconds each time:

```csharp
while (batch.ProcessingStatus != "ended")
{
    await Task.Delay(TimeSpan.FromSeconds(60));
    batch = await client.Messages.Batches.Retrieve(batch.ID);
}
```

5. **An ended batch is not assumed to be a fully successful one.** Every item in the result stream has its own outcome, one of four, and each is tested on `item.Result`:

| Outcome | Check |
|---|---|
| Succeeded | `TryPickSucceeded` |
| Errored | `TryPickErrored` |
| Canceled | `TryPickCanceled` |
| Expired | `TryPickExpired` |

6. **Someone has decided what each outcome triggers.** The job's owner can say what the program does for each of the four rows above, even if the action for some of them is a single log line.